**Decision guide: does the Google Calendar listing fit your task?**

The Claude marketplace's Google Calendar listing links Google Calendar with Claude so that you can see your schedule, manage events and coordinate meetings. It is added through its "Add to Claude" button. The questions below follow the five uses that the listing itself puts forward, each paired with the tools (named operations available to Claude) whose names sit closest to that use.

*Do you want to know what's coming up?* The listing counts understanding upcoming events as a use. The nearest tool names are `list_events`, `search_events` and `list_calendars`.

*Are you setting up a new meeting?* Scheduling by finding mutual availability is a listed use, and the tools include `suggest_time` and `create_event`.

*Does your calendar need changing?* Managing it by creating or updating events is covered. Besides `create_event`, the tools include `update_event` and `delete_event`.

*Are several people's schedules involved?* The listing describes the connection as useful for coordinating schedules across multiple people. Among the tools, `suggest_time` and `respond_to_event` have the most closely related names.

*Is there a meeting to get ready for?* Preparing by reviewing attendee lists and details is the fifth use, and `get_event` is the tool named for a single event.

In total the Google Calendar listing provides nine tools: `create_event`, `delete_event`, `get_event`, `list_calendars`, `list_events`, `respond_to_event`, `search_events`, `suggest_time` and `update_event`.